# `compaction` on the token-counting endpoint

The `compaction` parameter has no effect on the Claude API's beta `POST /v1/messages/count_tokens` endpoint. On `POST /v1/messages`, it asks for the conversation to be summarized into a `compaction` block. The counting endpoint accepts the parameter and then ignores it, which means the returned count describes the conversation in `messages` exactly as it was sent, not a summarized version of that conversation.